Compaction on Claude Platform is useful even before a conversation nears the context window limit. It swaps older content for a concise summary, which keeps the active context small. That matters because response quality degrades as a conversation grows. Threshold compaction (beta) in the Messages API performs this swap automatically when input tokens reach a configured threshold.